**Halfway through and missing a permission**

On his first attempt to connect a museum's audio-guide script generator to Claude, a developer got as far as the purchase screen and found that his account couldn't buy anything. He wants to know everything he lacks before he writes to the museum's cloud administrator again.

Account setup for Claude Models on Google Cloud (Anthropic managed) has three prerequisites, and his message should list all of them:

1. **Purchasing:** permission to purchase in Google Cloud Marketplace, held on the billing account.
2. **Services:** permission to enable services on the project.
3. **Console access:** an IAM role (Google Cloud's way of granting permissions) that lets him open the Claude Console, which the last setup step requires.

For the third item, the offering has three predefined IAM roles, and only `roles/claude.admin`, granted on the project, opens the Claude Console.